**Testing a plugin before it is on GitHub**

You don't need to push a plugin to a repository to see whether it works in Claude Code. Your working copy can be loaded directly into a session. Move to the parent directory, the one holding the plugin folder, and launch Claude Code with that folder's path:

```bash
claude --plugin-dir ./expense-reports
```

Here `expense-reports` is an example plugin name, so substitute your own. The option that does the loading is `--plugin-dir`.